Code that compares a Skill's origin to the string `"custom"` or `"anthropic"` matches the beta shape of the Claude Skills API. After the `skills-2025-10-02` header is removed, that information arrives as an object like `{"type": "custom"}`, with `"anthropic_example"` as the example catalog value, so read `source.type`. Version objects also stop returning a field that only ever repeated the Skill's `name`: `directory`.